**Q: An engineer left last week. I figured their scheduled agents on our self-hosted Claude Managed Agents server died with their access. Is there anything to clean up?**

There is. When a person leaves or loses their role, their scheduled deployments keep starting sessions in their name. An administrator stops them permanently like this:

1. Look up the person's subject in your identity provider. It is their `sub` claim, unless you set `subject_claim` to a different one.
2. List scheduled deployments with the percent-encoded subject in the `created_by_ids[]` query parameter. Send both the `managed-agents-2026-04-01` and `self-hosted-2026-12-01` betas, or the server lists everyone's.
3. Check that every result names the person as its creator.
4. Archive each scheduled deployment that the person created.

If the engineer also had the server API key, review the scheduled deployments created with that key.